**How many tokens does each computer use screenshot cost, and what do I do as they pile up?**

Budget roughly 1,000–1,800 input tokens per screenshot. In a long agent loop, the history also approaches the Claude API's limits on image count and request size, so shorten it before you get there. The right method depends on the model.

On models with preserved thinking, use on-demand compaction, which is in beta. Stay away from pruning (removing older screenshots from the history), because it invalidates the thinking blocks that come later.

On all other models, pruning older screenshots is the recommended approach. Check which group your model belongs to before you write the history logic, since a switch of model can change the answer.